A server whose address and OAuth client are specific to each organization explains why one CRM is not reached through the manifest of Anthropic's small-business plugin. That server is Headless 360, and the CRM is Salesforce. Owners who use it add it themselves as a custom connector. The different setup does not change its standing: under the plugin's connector-neutrality rule, once added it ranks equally with the other CRM connectors.